**What do you actually get when you add the Form.io plugin from the Claude marketplace?**

The Form.io plugin is a bundle with three parts. First comes the Form.io MCP server, listed as Formio MCP. Second is a skill library whose coverage extends to every endpoint in the Form.io API. Third, the plugin supplies guidance on the form JSON schema, meant for generating Form.io forms and resources and for editing them. Its marketplace listing sums this up as "Form.io MCP server + skill library." The skill library includes skills such as formio-api, the API reference, and formio-application, which builds or extends apps backed by a Form.io project.